# Troubleshooting: asynchronous Foundry calls in the Anthropic Python SDK

**Situation.** Code that worked with the synchronous `AnthropicFoundry` client was moved into an `asyncio` program and no longer behaves as intended. Work through these checks in order.

**Check the class.** Asynchronous access to Foundry uses a separate client, `AsyncAnthropicFoundry`, which is imported from `anthropic` and constructed with `api_key` and `resource` (the name of your Foundry resource).

**Check for `await`.** On the asynchronous client, `client.messages.create` is awaited. The call sits inside `async def main()`, and `asyncio.run(main())` starts it.

**Check how the reply is printed.** The awaited message holds content blocks in `message.content`. A plain `for` loop goes over them and prints `block.text` only when `block.type == "text"`.

**Check the streaming keywords.** Streaming on `AsyncAnthropicFoundry` needs `async` in two places. The stream is opened with `async with`, and `stream.text_stream` is consumed with `async for`. Plain `with` and `for` are the forms for the synchronous client.

This reference program passes all four checks:

```python
import asyncio
from anthropic import AsyncAnthropicFoundry

async def main():
    client = AsyncAnthropicFoundry(
        api_key="...",
        resource="my-resource",
    )

    message = await client.messages.create(
        model="claude-sonnet-5-6",
        max_tokens=1024,
        messages=[{"role": "user", "content": "Hello!"}],
    )
    for block in message.content:
        if block.type == "text":
            print(block.text)

    async with client.messages.stream(
        model="claude-sonnet-5-6",
        max_tokens=1024,
        messages=[{"role": "user", "content": "Write a haiku about programming"}],
    ) as stream:
        async for text in stream.text_stream:
            print(text, end="", flush=True)

asyncio.run(main())
```

The first half makes a single awaited request, and the second half prints streamed text piece by piece.